`inference.credentials.supplier` (`CMA_INFERENCE__CREDENTIALS__SUPPLIER`) names the origin of the credential that a self-hosted Claude Managed Agents server presents to its model gateway. It is required with `inference.provider: gateway` and has no default. The value `env` means one long-lived key. The value `oauth_exchange` means short-lived tokens. The value `azure` means Microsoft Entra ID tokens issued to the server's own Azure identity.